# Briefing: Stories and Maps as Routes to a Competitor's Positioning

**Subject:** two positioning tools in the competitive-brief skill, which belongs to the marketing plugin in Anthropic's knowledge-work-plugins repository and runs with `/competitive-brief`.

**Narrative Analysis.** This framework is applied to each competitor and identifies the story arc in its messaging through four elements:

- The **Villain** is whatever problem or enemy the competitor positions against, with the status quo, legacy tools and complexity given as examples.
- The **Hero** is the central figure of the story, who could be the customer, the product or the team.
- The **Transformation** is the before/after being promised.
- The **Stakes** are the consequences of not acting.

According to the skill, the exercise reveals positioning strategy and emotional appeals.

**Positioning Map.** Where the narrative describes a single company, the map places competitors together on a 2x2 matrix. Its axes are the two dimensions most important to the user's market. Once competitors are plotted, the task is to find the underserved quadrant or the place where the user's differentiation is strongest.

**Suggested axes.** Five pairs are offered as common choices. Price vs. Capability runs from low cost and basic to premium and full-featured. Ease of Use vs. Power contrasts simple and limited with complex and flexible. SMB Focus vs. Enterprise Focus sets self-serve, individual products against sales-led, team ones. Point Solution vs. Platform distinguishes doing one thing well from doing many things. Innovative vs. Established weighs a new approach against a proven track record.